**Reading a load-test result by eye in the MCP Inspector**

Where the results of a finished MCP Inspector load test appear depends on the front end that ran it. In the web client they are laid out as tables. From the CLI or mcpdo they are written to stdout, and at an interactive terminal with no format chosen they arrive as a brief human-readable table, the same one from both tools. Colour is on by default, and setting `NO_COLOR` removes it. To request that table explicitly, pass `--format text`.

```bash
mcpdo @my-server tools/call search query:=mcp --load --load-concurrency 20 --load-duration 30
```